**Q: New here. Will there be a record of what infrastructure the MCP project already runs and who is responsible for each piece?**

Producing one is an initial deliverable of the Model Context Protocol (MCP) Infrastructure Working Group, the group that builds and maintains MCP's shared infrastructure and automation. The deliverable is to document three things: the existing infrastructure, its owners, and the manual tasks that remain.

The owner information matters because changes to another team's infrastructure require agreement with the responsible owners. The record of manual tasks lines up with the group's direction to start with gaps and repeated manual work. Documentation counts as one of the group's core outputs, next to working infrastructure and automation repositories.